**I assume Tome's AI sales assistant only works from a company's own internal sales data. Is that right?**

No, it draws on outside material as well. As Anthropic's customer case study describes it, Tome pulls data from a company's sales and marketing stack alongside external sources. The external sources it names as examples are financial filings, websites and news. Claude then analyzes this information, internal and external together, to produce insights about the target account, which is the company that the sales rep wants to approach.